A tutoring app charges students a flat monthly fee, so its developer watches the cost of every conversation. He wants the tutor agent to keep answering while it runs a student's code through a slow grader. His plan is to launch the session, watch the spending, and add a cap if it climbs.

That order doesn't work in Claude Managed Agents (beta, header `managed-agents-2026-04-01`). Async tools, the feature that lets an agent keep working and respond during tool calls, can add runtime and token costs. The way to limit them is a session budget, and a budget can't be added to a session later.

The cap therefore goes in the same creation request that sets `async_tools` to `{"type": "enabled"}`. A session created with async tools and no budget stays without one. A budget's amount is given in cents, so "500" means $5.